**Building a document assistant that runs on any Claude provider**

Suppose an app reads PDFs, cites its evidence, streams answers and keeps notes with the memory tool. Every piece of it is generally available whether the provider is the Claude API, Claude Platform on AWS, Amazon Bedrock, Vertex AI or Microsoft Foundry. It can also rely on Messages, tool use, search results content blocks, the 1M context window, extended thinking, adaptive thinking with effort, and the bash and text editor tools. If it measures prompts with token counting, that is also GA everywhere, but support for Claude Mythos 5.2 and Claude Fable 5.2 on Bedrock has not been confirmed.